# Review of a Draft Onboarding Blurb About the MCP Governance Working Group

A contributor to the Model Context Protocol (MCP) project drafted this summary for newcomers:

> The Governance group is an Interest Group that discusses project rules. It edits anything in the docs whenever it likes. It has already published the community values workshop, and it takes the meeting notes.

**Comment 1: group type and mission.** The group is a Working Group (WG). "Discusses project rules" also undersells it. Its mission is to refine, document, and steward MCP's governance processes and community values, and it gives the project one home for revising governance documentation.

**Comment 2: "anything in the docs".** The stewardship is narrower. It covers content under `docs/community/` on governance, contributor-ladder, sep-guidelines, working-interest-groups, communication, antitrust, and project policies.

**Comment 3: "whenever it likes".** Only editorial revisions land autonomously. A substantive revision has to start with WG consensus, and it then follows the route laid down in the Authority & Decision Rights part of the group's charter.

**Comment 4: "already published".** The charter describes the values workshop as in progress. Landing it as a public artefact under `docs/community/` is part of the WG's stewardship of MCP's stated community values.

**Comment 5: "takes the meeting notes".** The in-scope task is decision recording, which is definitional work. The WG defines what counts as a project decision, who ratifies it, and how it gets recorded across meeting notes, GitHub Discussions, and the SEP record.

**Suggested rewrite:**

> The Governance Working Group stewards MCP's governance processes, community values, and governance documentation under `docs/community/`. It lands editorial fixes on its own, begins substantive revisions with WG consensus, and defines how project decisions are ratified and recorded.